# How to allow only your organization in Claude Desktop with MDM

Setting `forceLoginOrgUUID` in a machine-level managed profile limits standard Claude Desktop sign-in to your Claude organization and makes the app ignore an inference provider that a user adds in the app. You still manage settings in the Enterprise Admin Console. If the profile currently sets only app-behavior keys, adding this key changes which settings apply.

**1. Update the devices.** Install Claude Desktop 2.37337.0 or later first. An earlier version that finds this key ignores the admin console.

**2. Copy the key and value.** Open **Organization settings > Desktop 3P > Connection** and find **Desktop sign-in**. Copy **Key** and **Value** from the row **Allow only this organization with device management (MDM)**. The value is your Claude organization's ID. Don't substitute `deploymentOrganizationUuid`, a UUID that you generate yourself.

**3. Format the value.** One ID takes no braces and no quotation marks. Several IDs go in a JSON array entered as one string:

```text
One organization:       ID-1
Several organizations:  ["ID-1","ID-2"]
```

**4. Add it in the right place.**

- **Windows:** create a String value (`REG_SZ`) in the hive that holds the profile's other keys. When machine policy (`HKLM`) holds any value, the app ignores user policy (`HKCU`).
- **macOS:** if the Mac has a machine profile for the app, put the key in that profile.
- **Configuration template:** fill in the **Required organization** setting.

**5. Restart Claude Desktop** once the profile has reached the device. Afterward, a user who signs in to standard Claude Desktop with an account outside your organization sees "This account is not approved by your enterprise admin", and logging out is their only option.